Begin with a signal, turn it into a question, and end on the help that might be offered: this is the order for talking points on a call whose aim is to understand a prospect's pain, context and fit. Written out exactly, the structure is "Signal -> question -> how you might help". It is the talking point structure given for the Discovery call by the call-types guide in the partner-built Common Room plugin's call-prep skill.